The binder-gauntlet step catalogue (`steps.md` in Anthropic's `life-sciences` repository) asks for at least two different backbone generators across a design campaign. Its examples are RFdiffusion or a successor, BindCraft, PXDesign, BoltzGen, Proteina-Complexa, the ESM cookbook's gradient-guided design through ESMFold2, or another open generator that is installed. Some of these also design the sequence; for a batch from such a generator, step 2 (sequence design) becomes a redesign or is skipped.